Two sandboxes making the same call could see different results after December 15, 2026, because a new set of errors was rolled out in stages. The Claude API had begun refusing more calls, including those authenticated with a different organization's API key or token. The restriction applied to calls coming from Claude Managed Agents cloud sandboxes whose network access is set to `limited`.